Knowing what a Claude Code session is set to send to the organization's collector is different from knowing that the collector received it, and only the first can be shown in the session's status. For that reason, version 2.1.335, released December 3, 2026, changed the wording to state what is set to be sent. The place to see it is the Telemetry row under `/status`.